**One Claude client without spans, the other with them (TypeScript)**

*We have two `@anthropic-ai/sdk` clients in one process. One serves users, and the other runs a noisy nightly batch script whose spans clutter our traces. Do I have to remove the global OpenTelemetry provider to silence the second one?*

No, the global setup can stay. The Anthropic TypeScript SDK lets you disable OpenTelemetry tracing per client by passing `false` as the `openTelemetry` constructor option:

```typescript
import Anthropic from "@anthropic-ai/sdk";

const client = new Anthropic();
const quietClient = new Anthropic({ openTelemetry: false });
```

Send the nightly script's requests through `quietClient`, which has tracing turned off. The setting covers only the client built with it, so `client` continues to produce spans through your globally registered tracer provider, context manager and propagator.